**Is there a plugin that lets me make animations just by telling Claude what I want?**

Stewdio is a plugin listed in the Claude marketplace for this purpose. It creates motion graphics, brand assets and animations in two steps. First, you describe what you want to make to Claude. Then you take the result into Stewdio's visual editor and refine it there. The listing sums up the workflow as "Create motion graphics, brand assets, and animations by describing them to Claude, then refine them in Stewdio's visual editor." The conversation with Claude is where a piece starts, and the editor is where you make adjustments.